**Same breaks after a repair: read the diff before reverting**

Identical break numbers following a code change look like failure, and the instinct is to roll the change back. In a Claude API preserved-thinking migration (Sonnet 5.5+, Claude Haiku 5.5 and other models with the check), that rollback can discard a correct fix. Other edits on the same pair of requests keep invalidating the thinking blocks, which holds the probe's drop count where it was until the last edit is removed. The measurement to consult at this stage is the pair diff, the `prefix_diff.py` output for the first-break pair.